**Test, build, deploy: the order in the deployment example**

Testing comes first, building second and deploying third in the example deployment workflow that Anthropic's plugin-dev command-development skill gives in `advanced-workflows.md`. The initialization command lists the Claude Code slash commands for these stages in its state file:

```markdown
Next steps:
1. Run tests: /deploy-test
2. Build: /deploy-build
3. Deploy: /deploy-execute
```

The testing stage reads `.claude/deployment-state.local.md`, runs `npm test` inline, marks the state 'tested', and tells the user to run `/deploy-build`. With `allowed-tools: Read, Bash(npm:*)` in its frontmatter, that command is `/deploy-test`.